The helper `anthropic.File()` sets two values on a multipart upload made with the Anthropic Go SDK: the file name and the content type. Its arguments come in a fixed order, with the reader first, the file name second and the content type third. An unwrapped `io.Reader` gets defaults instead. Its file name is empty unless it has a `Filename()` or `Name()` method, and its content type is `application/octet-stream` unless it has a `ContentType()` method.

```go
File: anthropic.File(file, "custom-name.json", "application/json"),
```